**Letting an automated job read flagged messages**

Suppose a job, not a person at a laptop, has to fetch flagged messages whenever Anthropic opens a Safety Case on Claude Platform. CLI sign-in is meant for your own computer, so the job takes the other route to a token for the beta Safety Cases API. It needs a Claude Console rule that carries the scope `flagged_messages:read`, matches exactly one workload identity, and has a service account holding the admin role. That rule is a federation rule, and the mechanism is Workload Identity Federation.